**Q: As a creative, I figured I have to pick a side, either pro-AI or anti-AI. Does Claude Academy's AI Fluency for Creative Work course tell you which one to choose?**

No. The course teaches that there is no single position on AI usage. The decision is made at the level of mode and task, so you ask where AI fits in a given mode of your work and in a given task. You might find a role for AI in one task and rule it out in another. The exercise "Your Personal AI Use Policy" follows this approach by having you decide the role AI plays across your modes of work.